**Q: Suppose checkout is paging but nothing that shipped recently matches the timing. What does the SRE agent's runbook in the "Ship Your First Managed Agent" workshop say to do then?**

The `incident-triage-runbook` skill in anthropics/cwc-workshops says that when no deploy lines up, the paged service may be a victim of something else. The agent widens the search in two stages. First it checks the `db_pool_utilization` metric across four services of the fictional e-commerce stack: checkout, cart, auth and inventory. Then it looks at the upstream dependencies, which the runbook names as `db-primary`, `db-inventory` and `idp.internal`.

The goal of both checks is given in four words: "Find what moved first." If the cause turns out to be a component or dependency, its name goes in the root-cause line where a commit SHA would normally appear.